Every turn failing, whether the reply is short or long, points a self-hosted Claude Managed Agents operator toward the model gateway. First confirm that the gateway's address and credential are correct. Next, see whether the gateway's log shows part of the request being rejected. If it does, the work belongs on the gateway, which must be made to meet the model gateway requirements.